**True or false: five claims about the Claude Messages API**

**"The Messages API is the only way to build with Claude."** False. Anthropic also offers Claude Managed Agents, a pre-built and configurable agent harness running in managed infrastructure, which suits long-running tasks and asynchronous work. The Messages API is direct prompting access to the model, and it suits custom agent loops and fine-grained control.

**"With message threads, my application no longer needs a conversation store."** False. Message threads are in beta. They let the API retain the conversation so that each later request sends just the new messages, but a thread is best-effort and short-lived. The application continues to hold the whole conversation.

**"A thread lasts an hour, so I can count on it for that long."** False. The 1-hour figure is an upper bound: the API deletes every thread no more than 1 hour after its last use. The number to plan around is 5 minutes, measured from the last response that the API stored.

**"A refusal tells me which policy category triggered it."** True. A response with `stop_reason: "refusal"` comes with a `stop_details` object that identifies the category, and this applies to every model.

**"Zero data retention applies without exception."** False. Standard Messages API calls for generating Claude responses are eligible for zero data retention (ZDR), but Covered Models are subject to restrictions.